**Q: Claude Opus 5.5 for coding: what does each effort level cost and score?**

Anthropic measured this on its subset of SWE-bench Pro, a coding benchmark whose subset scores are not comparable to the public leaderboard. The `effort` parameter sets how much the model thinks, calls tools, and checks itself.

| Effort | Tasks solved | Cost per task |
| --- | --- | --- |
| `low` | 87.4% | $0.11 USD |
| `medium` (default) | 92.8% | $0.21 USD |
| `high` | 95.3% | $0.29 USD |
| `xhigh` | 96.7% | $0.74 USD |

These costs are per task, not per solved task. The `xhigh` score for Claude Opus 5.5 comes from a single run, and the other three each pool two runs.